`Authorization` is the header in which `ant`, the Claude API's command-line tool, sends the API key. The output of the `--debug` flag shows its form: the word `Bearer` followed by the credential. In the printed trace, the credential is replaced by the placeholder `<REDACTED>`, so the header name and the bearer scheme are readable while the key is not. In the example trace of `ant --debug beta:agents list`, the line looks like this:

```text
Authorization: Bearer <REDACTED>
```